# How to Prepare an MCP Specification Enhancement Proposal Against the Design Principles

A Specification Enhancement Proposal (SEP) proposes a change to the Model Context Protocol (MCP). Core Maintainers refer to MCP's design principles when they accept or reject SEPs, so check your idea against those principles before you write it up.

**Step 1: Try to build it from what exists.** MCP supplies three foundational primitives: resources, tools and prompts. The principle "composability over specificity" says that MCP adds no protocol feature for a use case that can be assembled from these building blocks, which keeps the protocol's surface area small and implementations simple. Patterns that emerge from such composition are captured in extensions, with MCP Apps and Tasks as examples.

**Step 2: Look for prior use.** Under "standardization over innovation," MCP codifies conventions that already work across multiple implementations. It does not invent a new paradigm and hope for adoption. If your pattern is new, an extension is the best place to try it first.

**Step 3: Build a prototype.** A SEP cannot be accepted until it has a working prototype. This follows from "demonstration over deliberation," which values running implementations above theoretical debate and encourages contributors to prototype instead of designing by committee.

**Step 4: Bring evidence.** The same principle prefers evidence from real usage to hypothetical arguments, so report what happened when the prototype was used rather than what might happen.

**Step 5: Disclose conflicts.** Where your proposal runs counter to one of the principles, name that principle in the proposal and argue why the departure is justified.